Given a choice between having an agent generate pure JavaScript or TypeScript that then gets linted, Anthropic says TypeScript is usually the better option, since it supplies several extra layers of feedback. The advice follows from a broader view in "Building agents with the Claude Agent SDK" (September 2025) that deeper feedback serves an agent better. Anthropic's example of excellent rules-based feedback there is code linting.